**Where's the button to attach a Google Drive file to a Claude chat? My menu doesn't show "Connectors."**

With the Google Drive connector connected, the usual path starts at **+** at the lower left of the message box. Select **Connectors**, then **Add from Google Drive**, and either search for the file by name or select it from the list. Then write your question and send it.

Because your menu has no **Connectors** row, take the other route: select **Plugins**, then **Files**, then **Add from Google Drive** if it's listed. Should the file list have no search box, type the file's name in **Search plugins**, in the **Plugins** list.